**Q: I lead an engineering group adopting Claude Code. How can I see what instructions the agent is working to, and who changed them?**

Look at CLAUDE.md and its history. CLAUDE.md is the file of conventions, commands, architecture and common mistakes that Claude reads at the start of every session. Checked into Git, it is version controlled, which makes the agent's instructions both reviewable and auditable.

That works in three ways:

- Team conventions are applied through the file, so reading it shows what Claude has been told.
- Changes to the file are logged in Git history.
- Code owners approve those changes in pull request (PR) review.

An edit to the agent's instructions therefore follows the same path as a code change.